# Decision guide: what the breakdown chain does with the systems a plant has

Plants differ in what they have connected. This guide shows how `breakdown-to-next-report`, the breakdown chain in Anthropic's Claude for Manufacturing plugin, handles each case.

**Is a CMMS connector available?** A CMMS is a computerized maintenance management system. If one is connected, the skill reads assets, history and PM (preventive maintenance) plans from it, with Limble as the worked example. If not, the chain still runs, since it requires no connector. The breakdown event (asset, time down, symptom, fault codes) can come from conversation or a maintenance export instead, as a user report or a work order.

**Is there sensor data?** If so, the window around the failure is supplied as a CSV from the plant historian's export, either scheduled or on demand. If there is none, the chain runs without it.

**Are there photos?** Technician photos can be uploaded or taken from M365. Remaining inputs are whatever `breakdown-diagnosis` and `daily-production-report` read.

**Does the MES already hold a downtime row for the stoppage?** The MES (manufacturing execution system) row and the diagnosis record describe the same event, so the chain matches them on the same `asset_id` and a `started_at` within the same shift. A match yields one report row with the diagnosis fields attached. With no match, the output says so and the diagnosis record serves as the row by itself.

**Should the maintenance ticket be updated automatically?** The skill never does this, even with a connector in place. A CMMS connector's write scope for closing or updating work orders is unconfirmed (Limble's is not public), so the diagnosis stays advisory. The technician applies the draft, and nothing in the skill writes to a system.